A materials planner is asked how much of a bracket the plant will need, so that outside shops can price it. All he has written so far is that nothing was bought recently.

That alone would not do for the `supplier-quote-request` skill in Anthropic's Claude for Manufacturing plugin. Its demand picture, the volume information in a supplier quote request, is three labelled figures: historical usage, open demand, and forecast volume clearly labelled as a forecast. Each carries its window and as-of date, or else an explicit statement of absence such as *no forecast supplied*. The skill's example for open demand reads *2 open work orders, 440 pieces, due 2026-09-14, as of the 2026-08-31 export*. Suppliers price 100 a year very differently from 10,000 a year and cannot price against a missing row, so a package stating only the absence of usage has no demand picture.